Somewhere in months of team chat is the decision about which supplier a restaurant group chose, along with a file someone shared about it. The purchasing coordinator is writing a report in the Claude app and cannot remember whether the discussion happened in a channel or a one-to-one message. The Slack connector, which Anthropic introduced on October 1, 2025 to link a Slack workspace to the Claude apps, is built for this kind of lookup. Once Slack is connected, Claude searches the workspace's channels, direct messages and shared files to find context for better responses and research. Because all three places are covered, the coordinator can ask Claude about the supplier decision from the Claude app without first knowing where the conversation took place.